**Decoding with the same binary as the runner**

To make sure a session token is decoded by the exact binary the runner itself uses, a wrapper script should avoid typing a bare `claude` and letting PATH resolve it. Claude Code self-hosted environments (public beta for Team and Enterprise plans) hand every wrapper the absolute path of the runner's binary for running the `self-hosted-runner decode-token` subcommand. That path arrives in `CLAUDE_RUNNER_CLAUDE_BIN`.

```bash
claims=$("$CLAUDE_RUNNER_CLAUDE_BIN" self-hosted-runner decode-token)
```